**Two of my workers grabbed the same job and both continued a message thread from one response `id`. What does the second worker see?**

A 400 error, because the Claude API's message threads (beta) allow each response `id` to be continued once. The code depends on timing.

While the first worker's request is still running, the second gets `thread_continue_in_flight`. The usual cause of this code is a client's own earlier attempt. Let the running request finish and continue from its response `id`, or replay, which means sending the full conversation in a new create request.

After the `id` has been continued, the code is `thread_already_continued`. Continue from the thread's latest response `id`, or replay if your client never received that response.